Before an architecture-review tool compares its client firms with a CSV from Anthropic, the reviewer on the pull request asks how anyone knows that the saved file is whole.

The CSV is a version of Anthropic's zero data retention (ZDR) eligibility list. The Python SDK downloads it by version ID on the Claude API, the only place where the list requests work, and sends the required `platform-efs-attestation-2026-11-05` beta automatically:

```python
client = anthropic.Anthropic()

file = client.beta.user_profiles.eligibility_lists.download(
    "elst_011CZkZEw1jJdr7oATSiWoB2"
)

file.write_to_file("eligibility_list.csv")
```

The ID comes from the earlier request, `client.beta.user_profiles.eligibility_lists.list`, whose response also gives `size_bytes` and `sha256` for that version's file. Those two values answer the reviewer. The code must compare the saved file's size and SHA-256 hash with them before using the file. A difference in either value means downloading the whole file again.